**Getting back to work after a Foundry rejection**

Aisha, a contractor on an Azure-based project, keeps restarting her terminal because Claude Code reports `Microsoft Foundry authentication failed`. The message means Microsoft Foundry returned a 401 or 403, and the fix is to refresh whichever credential she configured:

* With an API key, she rotates `ANTHROPIC_FOUNDRY_API_KEY`.
* With a token, she mints a fresh `ANTHROPIC_FOUNDRY_AUTH_TOKEN`.
* With Microsoft Entra sign-in, she runs the command below so the default Entra credential chain can sign in again.

```bash
az login
```

If the credential is already current, the next check is Azure RBAC (role-based access control): her identity needs access to the Foundry resource. None of these steps apply when the message's hint says credentials are managed by this environment. In that case the app that launched Claude Code owns the credential, and she should retry or contact her administrator.